**`user.message` as a kickoff in Claude Managed Agents**

`user.message` starts a Claude Managed Agents session, meaning one run of an agent, as the alternative to `user.define_outcome` with a rubric. It fits three shapes of work: conversational sessions, agents that answer a stream of questions or requests, and runs that change records in outside systems, such as tickets, instead of producing an artifact. A session's kickoff uses one of the two events, never both.